# A tour of the nf-core/atacseq results folder

The nf-core/atacseq pipeline, version 2.1.2, writes its results into a set of subfolders. This tour follows the layout described by the reference in Anthropic's bio-research plugin, in the anthropics/knowledge-work-plugins repository.

**`bwa/mergedLibrary/`** holds the alignments. Files named `*.mLb.mkD.sorted.bam` are filtered, deduplicated and ready for analysis. The `bigwig/` subfolder contains the `*.bigWig` files, which are coverage tracks for genome browsers.

**`macs2/narrowPeak/`** holds the peaks. Its `*.narrowPeak` files are peak calls from MACS2 in BED format. One level down, in `consensus/`, the file `consensus_peaks.bed` contains the peaks merged across replicates.

**`deeptools/`** has two subfolders. Library complexity is shown in `plotFingerprint/`, and TSS enrichment (enrichment at transcription start sites) is shown in `plotProfile/`.

**`deseq2/`** is conditional. The plugin's reference says that it appears if the run was given `--deseq2_design design.csv`, the option for differential accessibility analysis. The design file has a `sample` column and a `condition` column, for example:

```csv
sample,condition
CONTROL,control
TREATMENT,treatment
```

**`multiqc/`** is the last folder in the listed layout.

Peaks and tracks can also be produced by the pipeline's test profile, which writes to a directory called `test_atacseq`:

```bash
nextflow run nf-core/atacseq -r 2.1.2 -profile test,docker --outdir test_atacseq
```

By the reference's estimate the test takes about 15 minutes, and it is expected to create both peaks and BigWig tracks.